**The summarization pass and the prompt cache**

The summarization pass that compaction runs missed the prompt cache when the request triggering it also carried changes. On August 25, 2026, Anthropic ran six triage-agent sessions on Claude Sonnet 5 with the 5-minute cache, switching from low to default effort and adding a tool on the request that triggered the first compaction. The pass wrote the 81,000-token context to the cache instead of reading it and cost $0.21 USD. It cost $0.04 USD when the changes came on the first request after compaction. Session totals were $0.92 USD and $0.75 USD respectively.